Generating two million output tokens can cost $1 or $5 on the same Claude model, depending on how large the prompts are. Prompts up to 100,000 tokens get output at $0.50 per million tokens, and larger prompts get it at $2.50. The other rates rise fivefold too: base input from $0.10 to $0.50, 5-minute cache writes from $0.125 to $0.625, 1-hour cache writes from $0.20 to $1, and cache hits and refreshes from $0.01 to $0.05. That model is Claude Haiku 5.5, the only one Anthropic prices this way.